Woken at night for an error spike, a backend engineer at a streaming service asks the next morning how bad the numbers really were and which rule justified the call.

In Anthropic's On-Call Kit (anthropics/oncall-kit), two fields of the paging-log entry answer her. The log is `paging-log.md`, where Claude records each page or no-page decision. Values holds the observed measurement and how long it was sustained, set against the threshold. Clause names the row of the paging table that tripped, or the exemption that applied. The template shows both with examples:

```
- Values: {{error rate 3.4%, sustained 7 min (threshold >2% / 5 min)}}
- Clause: {{which paging-table row tripped, or which exemption applied
  ("deploy window 10:00–10:20 — exempt")}}
```

In the sample, 3.4% for 7 minutes exceeds a threshold of more than 2% for 5 minutes. A deploy window is the sample exemption.